Henrik keeps a separate JSON file of Claude Code settings for the times he works away from his workstation. He has been copying its contents in and out of his regular configuration by hand before every trip.

With Claude Code v2.1.321 or later, the Remote Control server can take that file directly. The server, started with `claude remote-control`, lets a phone or browser drive sessions on his machine, and `--settings <file>` applies a JSON settings file to those sessions at the same precedence as `claude --settings`:

```bash
claude remote-control --settings ./away-settings.json
```

Two details matter. The value must be a file path, not a JSON string. The flag must also come after `remote-control`, because a global `claude` flag placed before it isn't carried over to the server's sessions. Remote Control is offered on Pro, Max, Ultra, Team, and Enterprise plans.